# Go/no-go checklist before PHI reaches Claude through Microsoft Foundry

Use this list only if your organization handles protected health information (PHI). The arrangement for that case is HIPAA readiness. Legacy zero data retention (Legacy ZDR) is not on the list, because you do not need it in addition.

**Agreements**

- [ ] A Business Associate Agreement (BAA) with Anthropic is in place. This applies to both Foundry hosting options, Hosted on Azure and Hosted on Anthropic.
- [ ] A BAA with Microsoft is in place if the deployment is hosted on Azure.

**Configuration**

- [ ] You requested the HIPAA configuration through your Anthropic account team.
- [ ] The HIPAA configuration is enabled on the Azure subscription used for these calls.

**Scope**

- [ ] Someone has read the HIPAA Implementation Guide, available at https://trust.anthropic.com/resources, and compared its requirements and covered features with the features your application uses.
- [ ] Someone has reviewed the list of what HIPAA readiness does not cover.
- [ ] Developers know that Claude Code sessions through Microsoft Foundry must contain no PHI.

The Claude Code item stays on the list even when every agreement is signed and the configuration is on. Claude in Microsoft Foundry qualifies as an eligible service under those conditions, yet HIPAA readiness does not cover Claude Code through Foundry. Claude Code is also not the only exclusion, so the review of exclusions belongs before the first request that carries PHI.